**`document.source.base64`**

`items.initial_events.user_message.content.document.source.base64` is the Base64 variant of a user-message document's source in the Anthropic Terraform provider's `anthropic_beta_deployments` data source. It has two read-only String attributes. `data` contains the Base64-encoded document data, and `media_type` gives the MIME type of the document, for example "application/pdf". The enclosing user message is one of a deployment's initial events.

```text
items.initial_events.user_message.content.document.source.base64.data        (String)
items.initial_events.user_message.content.document.source.base64.media_type  (String)
```